A fork, in Claude API prompt caching, is a side computation made as a separate API call, such as summarization, compaction or a sub-agent. It reads the parent conversation's cache only if its prefix is exactly the same. Rebuilding `system`, `tools` or `model` with any difference misses that cache entirely. A fork should copy the three fields verbatim and put its own content at the end:

```json
"model": <parent model, verbatim>,
"tools": <parent tools, verbatim>,
"system": <parent system, verbatim>,
"messages": [...history, {"role": "user", "content": "<fork-specific content>"}]
```